Board meetings at a community food bank always need slides, and the volunteer who maintains its donor app has been pasting Claude's bullet points into a template by hand every quarter. She wants a finished presentation file.

Agent Skills in the Claude API fit this job. A pre-built Agent Skill adds specialized expertise to Claude for work such as creating documents, analyzing data and processing files. She names the PowerPoint Skill, `pptx`, in the `container` parameter and enables code execution, which Skills require. The model must support the code execution tool. With a Python SDK `client`:

```python
response = client.messages.create(
    model="claude-opus-5-6",
    max_tokens=16000,
    container={
        "skills": [{"type": "anthropic", "skill_id": "pptx", "version": "latest"}]
    },
    messages=[
        {
            "role": "user",
            "content": "Create a 5-slide presentation about our quarterly food drives",
        }
    ],
    tools=[{"type": "code_execution_20260521", "name": "code_execution"}],
)
```

Downloading the generated presentation is a separate step after this request.